**Q: We have two Claude Enterprise orgs. Can I restrict Claude Code logins to just those two? And I was told the org lock does nothing unless forceLoginMethod is also set. True?**

You can restrict to both. The managed setting `forceLoginOrgUUID` accepts either one organization UUID or an array of them, and it blocks login to any other org. A single UUID has an extra effect: it auto-selects that organization at login.

What you were told is mistaken. The org restriction applies without `forceLoginMethod`. That setting, which takes `claudeai`, `console` or `gateway`, is recommended alongside the UUID pin so that users skip the account-type chooser, for example:

```json
{ "forceLoginMethod": "claudeai" }
```